A graduate student cataloguing bird sightings for a nature reserve wants Claude to tidy volunteers' field notes. His code is in Python, and he would like this experiment to live in its own folder, with its packages kept apart from his other projects.

The Anthropic SDK for Python is the library for calling the Claude API from Python code, and its package name is `anthropic`. Three lines prepare the project:

```bash
mkdir claude-quickstart && cd claude-quickstart
python3 -m venv .venv && source .venv/bin/activate
pip install anthropic
```

The first line creates a directory and moves into it. The second makes a virtual environment called `.venv`, a separate space for this project's packages, and activates it. The third installs the SDK. From there, a script in that folder can begin with `import anthropic` and create a client with `anthropic.Anthropic()`.